**How many Inference hooks do I budget for? One per product, plus one for mobile?**

Plan for one. In a Claude Enterprise organization, a single hook sends governed requests to your AI security server for an allow or deny verdict across all Claude products. That includes, but isn't limited to, claude.ai, Cowork, Claude Code, Claude for Microsoft 365, Claude Tag and Claude in Chrome. The surface makes no difference: web, desktop apps, mobile apps, the CLI and Slack all count.

File checks, the beta feature that evaluates uploaded files, are narrower. They cover only some uploads on claude.ai, so they don't reach every upload or every way that content gets to Claude.